# Word path and canvas paths compared: how `differentiation.json` is used

Anthropic's `k12-lesson-differentiation` skill can produce its teacher plan and three tier documents in more than one way. On the Word path a renderer makes the documents; on other paths they are Claude Docs and Design pages, built on the canvas. The starting point never changes: Claude writes `differentiation.json` at Step 5a, ahead of any document, as the baseline for all four.

| Question | Word path | Claude Docs and Design pages |
|---|---|---|
| How is the file used? | It is rendered block by block. | The pages are made from it. |
| Who sizes writing space and row heights? | The renderer does it by itself. | The skill assigns that work to Claude. |
| What does `"orientation": "landscape"` do? | The Word renderer ignores it. | Design pages are laid out that way. |

The `orientation` field is meant for a wide handout, and a document that omits it is portrait.

Both routes work from the same four entries in the `documents` array: `teacher_plan`, whose audience is `teacher`, and `worksheet_group_a`, `worksheet_group_b` and `worksheet_group_c`, whose audience is `student`.

One file can serve both routes because its block types form a content inventory rather than a layout. A `workspace` says "room to write here", a `fill_table` says "students fill in a grid", and a `fill_in` says "a blank in a sentence". `cards` marks parallel items, `group` marks blocks that stay together, and `page_break` marks the start of a new page. On the canvas, the skill has Claude render each of these however serves the page.